Owen built a chat helper for a bicycle rental shop. When customers ask what is in stock, staff look it up by hand and paste the answer in. He wants the helper to query the shop's inventory service itself. That capability is tool use, which lets Claude interact with external functions and APIs. The "Tool use with Claude" section of the Claude Academy course "Claude on Google Cloud" teaches how to extend Claude with custom tools and functions. It covers function calling, multi-turn tool interactions, batch tool calling and built-in utilities. Owen can apply the function calling material to his inventory lookup, then study multi-turn interactions and batch calling as the helper's jobs grow.